If baseline results show that the gain you want from a Claude-powered app would be lost in measurement noise, change the eval before changing the app. You can repeat each case more times, enlarge the set of cases, or score with a metric that makes finer distinctions. Acting at this point avoids spending five rounds on a loop that could never show a win. These are the options that `/claude-api hillclimb`, the workflow for iterating on a fixed eval, offers for a noise floor that is too large.